**`thinking_dropped` with `prefix_binding_mismatch`**

`thinking_dropped` paired with the reason `prefix_binding_mismatch` is an entry in the Claude API's `input_transformations` array, available with the beta header `thinking-binding-controls-2026-08-01`. It means the thinking block at the entry's `path` failed the prefix check: what now comes before the block is not what the block recorded, so the API removed it from the request. This entry is yours to fix, and the fix begins with finding what your code changed earlier in the conversation.